The Antwork plugin for Claude includes five audit agents: `antwork-cadence`, `antwork-content`, `antwork-growth`, `antwork-performance` and `antwork-voice-analyst`. Each one is a read-only analysis agent, and each owns a single dimension of the Antwork audit, which is the plugin's review of a social-media presence managed through Antwork.